`/model` is the Claude Code command for changing which model a session uses. Claude Code runs on the same models as the Claude app, and the switch can be made in the middle of a session by typing:

```
/model
```

From there you pick the model that suits the work. Sonnet, Opus, and Haiku each fit different kinds of task, and Sonnet is the recommended default.